Building a set of related resources through Model Context Protocol (MCP) tools in a Claude Code plugin takes four actions in the order that the plugin-dev toolkit lays out. The parent resource comes first. Child resources are created second, linking the resources together is third, and adding metadata closes the chain. This sequence of MCP tool calls forms the Execute step of the "Multi-Step Workflow" pattern, found in tool-usage.md, the mcp-integration skill's reference on tool usage in the anthropics/claude-plugins-official repository.